**Modifying an existing claude-tag-plugins plugin**

CONTRIBUTING.md in anthropics/claude-tag-plugins gives two rules for changing a plugin that already exists. For an API endpoint change, the contributor updates the relevant `references/*.md` file and also `SKILL.md`, the plugin's connection guide and core operations, if the operation is documented there. For a script change, the contributor tests the script against the real service before opening a pull request.